Kenji edits a trade newsletter and relies on an agent that drafts market summaries, has them graded, and revises them. He asks the engineer beside him how many rounds of grading and rewriting happen before the agent stops trying, and whether fifty rounds would be possible.

The engineer reads the agent's deployment, a configured instance of an agent, with the `anthropic_beta_deployment` data source in the Anthropic Terraform provider, currently a public beta. The events sent to each session immediately after creation appear under `initial_events`, and the relevant number is `initial_events.user_define_outcome.max_iterations`. It counts the eval→revision cycles before giving up. The default is 3 and the maximum is 20, so fifty rounds is beyond the limit. The attribute is read-only in this data source, which means the engineer can report the value to Kenji from here but cannot change it.